Before approving an upgrade to Claude Opus 5.6, the lead engineer of an online chess-lesson site wants a list of what will fail, with no files touched. Her plan was to search the repository by hand for every Claude API call.

Claude can do that review through the `/claude-api` command. This prompt checks what would break and tells Claude to leave the code alone:

```text
/claude-api list what breaks moving to claude-opus-5-6. Don't edit code.
```

The review is useful because changing only the model ID isn't always enough: requests that work on the current model can return a 400 error on Claude Opus 5.6. Once she has read the list and agreed to go ahead, a second prompt has Claude migrate the existing project:

```text
/claude-api migrate this project to claude-opus-5-6
```